**A nightly job that moves to your own server**

Take an agent that produces a summary every night on hosted Claude Managed Agents. On a self-hosted server, one of its runs could be late, or could be skipped, and there are restrictions on what the job is able to use. Review both points against what the agent needs ahead of the migration. They're the extra limits that a self-hosted server places on scheduled deployments.